Cloudflare carries the traffic when Claude calls an MCP server in a private network, yet the design keeps MCP payloads unreadable to Cloudflare. The reason is an inner TLS layer running end-to-end between Anthropic's backend and the MCP Gateway that the customer deploys. Two other layers work independently of it: mutual TLS (mTLS) with IP validation on the Anthropic-to-Cloudflare link, and application-layer OAuth on every MCP server. Together these three form the defense in depth of MCP Tunnels, a private beta feature.